**My books are in Xero and we trade in Australian dollars. The close packet will say AUD rather than a plain dollar sign, right?**

Yes. When the ledger is Xero, the month-end-prep skill in Anthropic's Small Business plugin tells Claude to write each amount in the close packet with the organisation's currency code. An amount appears as `AUD 12,400` and never with a bare `$`. This holds for every figure in the packet. The code comes from the organisation's base currency, which `get_organisation_info` returns if the business context does not already have it. The rule itself lives in the plugin's `shared/currency-and-locale.md` file.